After a capital appeal, the lone communications staffer at a neighborhood library foundation faces a stack of thank-you emails. His mail-merge template reads cold and never mentions what the person actually supported. The Blackbaud connector in Claude can do better, because Claude retrieves donor information and gift details from Raiser's Edge NXT and drafts thank-you notes and outreach that refer to specific gifts. He asks:

"Draft a personalized thank-you email to Sarah Johnson for her recent $500 donation to the Building Fund campaign."

Drafting this way suits following up on donations and acknowledging major gifts. The result is an AI-generated draft, so he should review it before sending, and he should take particular care when the message involves sensitive donor data.